**I assume I have to finish the first stage before running Decision & Notification in Anthropic's prior-auth skill. Right?**

Correct. The Decision & Notification subskill (Subskill 2) of the Prior Authorization Review Skill, in the anthropics/healthcare repository, requires `waypoints/assessment.json`, the consolidated assessment from Subskill 1. It needs no tools, since all it does is generate documents. It begins by loading that file:

```python
import json
from datetime import datetime, timedelta

with open('waypoints/assessment.json', 'r') as f:
    assessment = json.load(f)
```

The instructions tell Claude to verify three things: that the file exists, that it has a recommendation field and that clinical data is available. If something is missing, Claude is to display "Assessment not found - Please complete Subskill 1 first." and exit the subskill.